Chain-of-thought verification means reviewing the reasoning behind an answer from Claude that looks wrong. It relies on the thinking feature, used with:

```text
display: "summarized"
```

The developer then reads the summarized reasoning in the `thinking` blocks, a review that can reveal faulty logic or assumptions. As an advanced technique against hallucinations, which are incorrect or context-inconsistent statements, it does not eliminate them, and critical information still needs validation.